An automation engineer, Aisha, scripts Claude Code with the `-p` flag. One of her runs ended with a tool call put off for later. When her script picks the conversation back up, she wants that postponed step skipped, because the job has changed since then.

Claude Code v2.1.328 or later reads `CLAUDE_CODE_DISABLE_DEFERRED_TOOL_RESUME` for this case. When it is `1`, Claude Code skips a deferred tool call on a resume or continue with `-p`. Aisha puts this line in her script ahead of the command that resumes the session:

```bash
export CLAUDE_CODE_DISABLE_DEFERRED_TOOL_RESUME="1"
```

Two limits apply. Skipping the deferred call does not block the action, since Claude can still repeat the call. The variable is also ignored in a settings `env` block, so adding it to `settings.json` has no effect.